Three things interest the developer of a brewery's tasting-notes agent as she watches a session: what kind of event arrived, what the agent said, and whether something failed. Her script digs these out of each full event with a chain of nested lookups.

The `ant` CLI can do that trimming itself for a Claude Managed Agents (beta) session. The `--transform` flag takes a GJSON path that reshapes each event, and `--format jsonl` prints one JSON object per line:

```sh
ant beta:sessions:events stream --session-id "$SID" \
  --transform '{type,text:content.#(type=="text").text,err:error.message}' --format jsonl
```

Each line is reduced to three fields. `type` is the event type, such as `agent.message` or `session.error`. `text` comes from the `content` entry whose type is `text`. `err` comes from `error.message`. A reading loop can then use short expressions such as `jq -r .type`. The stream should be opened before the message is sent, since it omits earlier events.